On a late shift, a support engineer named Hannah sees an empty value where she expected a customer's approval standing to be. She is about to tell the customer that they were never enrolled, then stops to check what the blank means.

In the Claude API, `UserProfilePrograms` gives a user profile's standing in each program, meaning a set of capabilities or exemptions that Anthropic approves for the end customer the profile represents. A program reads `null` in three cases: the profile has no status in it, the caller's organization is not entitled to read programs, or the response does not report that program.

Retrieving the profile reports every program, which rules out the third case:

```
GET /v1/user_profiles/{user_profile_id}
```

If the program still reads `null` there, either the profile has no status in it or Hannah's organization is not entitled to read programs.